**The five steps of the automated debugging GitHub Action**

The GitHub Action for automated debugging with Claude proceeds in five steps:

1. **Setup:** check out the repository, install dependencies and set up Claude.
2. **Log analysis:** fetch the last 24 hours of CloudWatch logs with the AWS CLI.
3. **Error processing:** Claude removes duplicates and identifies unique errors.
4. **Fix implementation:** Claude attempts to fix each error in the code.
5. **Pull request creation:** the fixes are committed and a pull request is opened for review.